**Q: Am I right that a finance agent has less room for after-the-fact review than agents in other industries?**

Yes, according to Anthropic's article "Building AI agents for financial services" (October 30, 2025). It contrasts finance with industries where decisions can be reviewed later. Financial agents, it says, often make choices that immediately impact customer accounts, market positions, or regulatory standing.

For that reason the article calls for fail-safe architectures. In such a design the agent is still allowed to act quickly, but it always acts within predefined risk parameters, which are limits set in advance. Those parameters are meant to protect two parties at once: the customers and the institution itself.